**Matching database symptoms to their cause in 0.20.0**

A server that won't start after an upgrade to self-hosted Claude Managed Agents 0.20.0 may be rejecting the form of a database connection string that you wrote. Sessions that end permanently point to something else, which has to be handled ahead of the upgrade by changing how servers connect. That second risk applies to deployments that reach the database through PgBouncer in transaction mode, including the one built into Azure.